**Missing runner or missing option?**

When SDK-driven summarizing is not available for a Claude API client, it helps to know which gap applies. A Go, Java, PHP or C# developer, or one on Python v1.0 or later, does have a tool runner, the helper that loops through tool calls, yet it lacks the client-side setting. A Rust developer or CLI user has no such helper in the first place. Either way, server-side compaction is the substitute for the setting in question, `compaction_control`.